Because "the gates must exist before automation accelerates anything through them", a team should have Claude reviewing PRs and hooks (scripts that allow, ask or block before Claude acts) serving as approval gates before Claude runs in CI/CD. The team also needs somewhere to run it, either a CI platform with claude-code-action or a runner able to call `claude -p`. Models are reached through the API, or through Bedrock, Foundry or Vertex when traffic must remain on the organization's cloud agreement. MCP servers for deployment targets and a sandbox profile without standing production credentials complete the setup in Anthropic's AI-native SDLC playbook.